While developing a Claude Code plugin, a failed connection to its stdio MCP server can lead to `Skipping connection (recent failure cached; retries automatically in 15 min, or edit the plugin config to retry now)`. Editing the config removes the wait: the next session or `claude -p` run that loads the modified server entry attempts to connect. The edit goes in the plugin's `plugin.json` or `.mcp.json`, and it changes the server's `command`, `args` or `env`.